**Annotated pre-registration entry: the cost-plausibility screen for a Claude tier**

Before searching Claude model tiers and effort levels for a cheaper configuration, you decide which tiers are "cost-plausible" enough to be grid rows. A tier that is screened out becomes an above-grid extension. The verdict and its basis are written into the pre-registration, and an entry can follow these five fields.

**1. Projection.** State the tier's projected low-effort cost: its token prices multiplied by a billing texture (the token usage profile) taken at matched, low effort.

**2. Origin of the texture.** Usually the round-0 diagnostic has already produced a low-effort texture on the old model. If you hold only the baseline's texture at its own effort, discount it by the effort ratio measured in round 0 before applying the bar. Skipping the discount inflates the low cell by roughly that ratio, which pushes toward silently excluding the tier.

**3. Price bar.** Compare the tier's low cell with the medium cell of the next tier down. Write down the whole error band, since measured projections have been about 2× optimistic and 2.8× pessimistic. The tier fails only if no projection within the band comes in under the bar.

**4. Token-economy evidence.** List anything measured or reported that suggests the tier closes the gap in this workload's regime. Smarter tiers spend fewer tokens per task, but the size of the effect depends on regime and model pair, and existing readings are single draws. Cite them for direction only.

**5. Verdict.** Exclude the tier only when field 3 fails and field 4 is empty. Otherwise keep it. A mistaken inclusion costs one probe of the tier's cheapest cell, and a fail there prunes a whole effort column. A mistaken exclusion is silent, and only the on-fail extension trigger can recover it.